At a plant nursery, staff approve each form entry that an ordering agent proposes. The developer also wants to swap common plant names for catalog codes before anything gets typed into the supplier's site.

With the beta browser toolset in the Claude Python or TypeScript SDK, override `execute` in a driver subclass and change the input before calling the parent's `execute`:

```python
class CatalogBrowser(MyBrowser):  # MyBrowser is your driver
    def execute(self, context, name, input):
        input = to_catalog_codes(name, input)  # your function
        return super().execute(context, name, input)
```

Order matters here. This before hook runs only after the URL policy, the file policy, and `confirm`, the approval callback, have finished. The SDK doesn't check the changed input again, so staff approved the original text and not the rewritten version. Overriding `execute` also makes the SDK count every member as implemented, so turn off unsupported ones with `configs`.